**Computer use beta for Claude Team and Enterprise**

Computer use is the Claude feature in which Claude takes screenshots and works in apps on a member's computer through Claude Desktop. On November 20, 2026, Anthropic's Claude changelog announced that it was rolling out gradually, in beta, to Team and Enterprise plans. The feature stays off for an organization until an Owner or Primary Owner turns it on.